Code that reads the messages listed in a Safety Case (an investigation request in Enterprise Frontier Safeguards, beta) has to allow for gaps. The sender's `user_profile_id` may be left out although you sent a user profile. A Transcript may be unavailable: `object_key` is `null` when Anthropic kept no copy, and the object itself can be absent. In a key, expect the workspace UUID as the folder rather than the `wrkspc_` ID, or `default` when no workspace is named. `item_id` carries the Messages API response's `id`. These fields sit in the file's `transcripts` array.